**I've worked with plenty of REST APIs, so I assume changing a workspace member in the Claude API is a PATCH or PUT on the member's URL. Correct?**

The URL is the one you expect, but the method is different. Update Workspace Member in the Claude API uses POST:

```
POST /v1/organizations/workspaces/{workspace_id}/members/{user_id}
```

Here `{workspace_id}` is the ID of the Workspace and `{user_id}` is the ID of the User. The Workspace Members resource has two POST operations, and the path tells them apart. With `/{user_id}` at the end, POST updates a member. Sent to `/v1/organizations/workspaces/{workspace_id}/members` with no user ID, POST is Create Workspace Member.